An airline maintenance software team already has a carefully tuned agent for parsing logbooks and wants the big background jobs to reuse it instead of inventing new helpers.

Dynamic workflows in Claude Managed Agents (beta, header `managed-agents-2026-04-01`) let an agent write a program that runs many agents. To make an existing agent available to that program, list it in `workflows.predefined_agents`, which holds up to 20 entries:

```json
{
  "multiagent": {
    "type": "multiagent_20261001",
    "workflows": {
      "type": "enabled",
      "predefined_agents": [{ "type": "agent", "id": "agent_01Lm4cV8yQ2tNs7XbKdR5h" }]
    }
  }
}
```

A run may use listed agents, inline agents (ones the workflow defines itself), or a mix. With an empty list, the workflow defines all of them. Agents for direct delegation belong in a different list, `subagents.predefined_agents`, with its own limit of 20. Amazon Bedrock does not support the `multiagent_20261001` type.